Clouds often ruin exposures on a remote-telescope rental app. The developer first reported these failures to Claude with no explanation, then tried attaching the washed-out frame as evidence. Both requests were refused.

In the Claude Messages API, a `tool_result` marked with `status: "failed"` or `is_error: true` has two content rules. Missing or empty `content` returns ``content cannot be empty if `is_error` is true``. A block of any type other than text, such as an image, returns ``all content must be type `text` if `is_error` is true``. The messages name `is_error`, yet they cover the async tools value `"failed"` as well.

Say what failed, in text only:

```json
{"type": "tool_result", "tool_use_id": "<id of the call>", "status": "failed", "content": [{"type": "text", "text": "Exposure failed: cloud cover"}]}
```

Don't put `status` and `is_error` on the same block.